**Q: I've always assumed browser agents look at screenshots to decide where to click. Microsoft's Playwright plugin for Claude works that way too, doesn't it?**

No. Playwright MCP, the browser automation server behind the Playwright plugin in the Claude marketplace, automates browser interactions through structured accessibility data rather than screenshots. Claude works directly with the page's accessibility tree, which is where that structured data comes from. According to the plugin's marketplace listing, this approach gives fast, lightweight automation without requiring vision models, and it makes interactions deterministic and reliable. Taking screenshots is still one of the plugin's listed capabilities, so you can ask for one, but screenshots are not the basis of the automation.